# Worked example: a bakery owner takes the first lesson

Imagine Dana, who runs a neighborhood bakery and starts the Claude Academy course "AI Fluency for small businesses".

**Getting access.** The course has learners practice with a language model from start to finish, so Dana first does the access exercise. It is budgeted at 5–10 minutes.

**Meeting the lesson's goals.** The first lesson expects three outcomes. Dana should be able to say what AI Fluency is and why it matters to an owner like her. She should be able to articulate her values, goals and constraints, which makes AI collaboration more effective. She should also be able to name her objectives for bringing AI tools and capabilities into her operations. Dana notes that she values friendly service, has few spare hours and wants help with routine writing.

**Reflecting.** The lesson closes with three questions, and Dana answers each:

1. Did the AI conversation surface anything new about the business? She realized how much of her week goes to repetitive messages.
2. Which parts of operations stand to benefit most from AI collaboration? She picks that routine writing.
3. What values or standards should guide her use of AI? She wants everything to sound like her shop.

**Directing the gains.** The course teaches that each efficiency gain should turn into better customer service and more time for high-value work. Dana plans to spend any hours she saves with customers and on custom orders.